Having built several custom tools for a real-estate assistant, a developer assumes that reading a listing link follows the same loop. She starts writing a handler to download the page and send its text back to Claude.

No handler is needed with the web fetch tool. It is a server tool, which means that the Claude API does the work: it fetches the content during the request and inserts the results into the conversation. The application runs nothing and returns no `tool_result` for the fetch. In a Python Messages API call, declaring the tool is the whole integration:

```python
tools=[{"type": "web_fetch_20260318", "name": "web_fetch"}]
```

Timing differs in one case. If Claude calls web fetch and one of her client tools in the same group of parallel tool calls, the API runs the fetch after she returns the client tool's `tool_result` blocks.